**How `availableModels` merges across Claude Code settings scopes**

`availableModels`, the Claude Code model allowlist, can appear in several settings scopes. When the managed settings that Claude Code applies define it, that list alone applies, unless a host platform replaces it. When they do not, the lists from user, project and local settings are concatenated and deduplicated into one effective list. Behavior differed before Claude Code v2.1.175, when entries from lower-precedence scopes merged into the managed list.